# Pairing transcript: finding out what an agent did overnight

Two engineers are looking at a Claude Managed Agents (beta) session that refactored a repository while they were away. They use the Python SDK, where `client` is the SDK client and `session` is that session.

**Noor:** I can't just open the event stream now, can I?

**Felix:** A stream delivers only the events emitted after it opens, so last night's work won't be on it. List the past events instead. Without a filter, the call retrieves the full event history.

```python
events = client.beta.sessions.events.list(session.id)
for event in events.data:
    print(f"[{event.type}] {event.processed_at}")
```

**Noor:** So the events sit in `data`, and each one gives me a `type` and a `processed_at`. That's a long printout, though. I only care about which tools ran and what came back.

**Felix:** Then name those two event types in the `types` filter, and the API returns only those.

```python
events = client.beta.sessions.events.list(
    session.id,
    types=["agent.tool_use", "agent.tool_result"],
)
for event in events.data:
    print(f"[{event.type}] {event.processed_at}")
```

**Noor:** The loop didn't change at all.

**Felix:** Right, you still iterate over `events.data`. `agent.tool_use` selects the calls, and `agent.tool_result` selects their results.

**Noor:** Our reporting service is written in Go, and I sometimes check from a terminal. Is the filter named the same there?

**Felix:** Not quite. Go and C# capitalize it as `Types`. With curl it is `types[]`, and the CLI flag is singular: `--type`. The lowercase `types` is what you pass in Python.